**My cleanup script reads `id` from the response after deleting a Managed Agents session resource. That's the standard field, right?**

It's the deprecated one. In the `BetaManagedAgentsDeleteSessionResource` object, which the Claude API's beta endpoint `DELETE /v1/sessions/{session_id}/resources/{resource_id}` returns, `id` is marked deprecated and `session_resource_id` is the field to use instead.

Switching is a simple rename, because `id` always has the same value as `session_resource_id`:

```json
{
  "id": "sesrsc_011CZkZBJq5dWxk9fVLNcPht",
  "session_resource_id": "sesrsc_011CZkZBJq5dWxk9fVLNcPht",
  "type": "session_resource_deleted"
}
```

Change the key that your script reads from `id` to `session_resource_id`, and it will get the same string as before.